**Using a tool only you have connected**

Mei works in marketing and has linked a tool to her own claude.ai account through a connector. In a Slack channel she asks Claude for a campaign summary, and she has been copying data out of that tool and pasting it into the thread by hand.

Claude Tag can spare her the copying. In channels, Claude normally acts with its own service accounts, which an organization Owner provisions. For a task a user hands it in a channel, Claude can also use that user's own claude.ai connectors.

There is one condition: Claude uses them only after the user allows it. Mei hands Claude the task in the channel and allows the use of her personal connector for it. Until she does, Claude works on the task without her connectors.